**I just installed the Mintlify plugin and I'm new to all this. I assume I need some special command to turn it on before Claude will use it?**

You don't. With the Mintlify plugin from the Claude plugin marketplace, you ask Claude for help with any Mintlify task, and the plugin's skill activates automatically. Ordinary requests are enough. The listing suggests prompts such as "Update the quickstart guide based on this user feedback", "Set up a changelog", and "Use the mint CLI to get recent user comments and identify any pages to update." Those examples span editing an existing guide, adding a changelog, and gathering user comments to find pages that need revision.